`{ from: agent_id }` is the value to give a header in `inference.headers` for per-agent metering on a self-hosted Claude Managed Agents server. The header then holds the ID of the session's agent, and that remains true on calls that a subagent makes. Three sibling sources supply other IDs: `request_id` for the model call, `session_id` for the session, and `environment_id` for the session's environment. The server adds the configured headers to every model call.